**Q: I've got installation steps, a long tutorial, some usage examples and a few implementation notes for my slash command, and right now they're all in one pile. How should I split them up?**

Anthropic's plugin-dev command-development skill assigns documentation for a Claude Code command to four locations. The command file holds core usage, examples and inline explanations. The README holds installation, configuration and troubleshooting. Separate docs take detailed guides, tutorials and API reference. Comments carry implementation details for maintainers.

Applied to your pile, the usage examples go in the command file, the installation steps go in the README, the tutorial becomes a separate document, and the implementation notes go in comments.